**Q: I'm new to this. Once I connect to the Zoom RTMS media server, how do I tell audio apart from chat or transcripts?**

A: Check the `msg_type` field of each message. On the media WebSocket, the RTMS connection that carries data, your client first sends msg_type 3, `DATA_HAND_SHAKE_REQ`, the media handshake with its parameters, and the server replies with msg_type 4, `DATA_HAND_SHAKE_RESP`. After that the server delivers each kind of data under its own number, as listed in the manual WebSocket example of the partner-built Zoom plugin (anthropics/knowledge-work-plugins):

- 14, `MEDIA_DATA_AUDIO`: audio data
- 15, `MEDIA_DATA_VIDEO`: video data
- 16, `MEDIA_DATA_SHARE`: screen share data
- 17, `MEDIA_DATA_TRANSCRIPT`: transcript data
- 18, `MEDIA_DATA_CHAT`: a chat message

The example switches on these values and calls a separate handler for each.